A video-editing assistant starts a slow render through a tool and tells Claude the job is still in progress. Claude finishes its turn, the app closes the task, and the render's outcome never reaches the conversation. An automatic nudge for blank replies adds to the confusion.

This involves async tools in the Claude Messages API, where an application can answer a tool call with `status: "running"`. Claude can end its turn, reported as `stop_reason: "end_turn"`, while such a call hasn't finished. The app therefore has to keep track of the render and send that call's result when it's ready.

The nudge needs an exception too. A continuation prompt, meaning a new user message such as "Please continue", is a last resort for empty `end_turn` responses. It shouldn't be used when the response is empty and an async tool call is still running.